Support for finishing a Claude turn in a later request has to be checked offering by offering, since no two of these model lists match: Microsoft Foundry (hosted on Azure), Claude Platform on AWS, Amazon Bedrock and Amazon Bedrock (bedrock-runtime). Claude Sonnet 5.6, for instance, appears on the first two only. All four provide the capability as a Messages API beta called Resumable Messages. On bedrock-runtime it is limited to InvokeModel, so Converse calls can't use it, and neither Bedrock offering has it in AWS GovCloud.